**I've got an MCP server with tools I'd like Claude to use from my C# app. Do I need to convert each tool definition by hand?**

No conversion is needed. Tools from the MCP C# SDK (`ModelContextProtocol`) work directly with an `AnthropicClient` from the Anthropic C# SDK once it is exposed through `IChatClient`, the interface from `Microsoft.Extensions.AI.Abstractions`.

```csharp
using Anthropic;
using Microsoft.Extensions.AI;
using ModelContextProtocol.Client;

AnthropicClient client = new();

IChatClient chatClient = client.AsIChatClient("claude-opus-5-6")
    .AsBuilder()
    .UseFunctionInvocation()
    .Build();

McpClient server = await McpClient.CreateAsync(
    new HttpClientTransport(new() { Endpoint = new("https://learn.microsoft.com/api/mcp") }));

ChatOptions options = new() { Tools = [.. await server.ListToolsAsync()] };

Console.WriteLine(await chatClient.GetResponseAsync("Tell me about IChatClient", options));
```

`McpClient.CreateAsync` creates the client for the server's endpoint, and `ListToolsAsync()` returns its tools. Those go into `ChatOptions.Tools`, and the options are passed to `GetResponseAsync` with the prompt. Replace the endpoint with your own server's URL.